While chatting inside his catering project, a restaurant owner notices that Claude knows his general preference for metric units, which he mentioned in a chat outside any project. He asks Claude to drop that note, and Claude can't do it from there.

In Claude Desktop on third-party (3P), projects share memory by default from version 20.10192.0. In a Chat conversation inside a project, Claude can read, but not change, the user's memory. In a conversation outside a project, Claude can read, but not change, the projects' memory.

Deleting follows the same boundary. In Claude Desktop 20.12914.0 or later, Claude can delete a note when the user asks it to forget something, but only a note that it can update. The owner should open a conversation outside a project, where Claude can update his user memory, and ask it to forget the preference there.